**Planning a ticket breakdown for our Claude Enterprise MCP tunnel rollout. Is this one person's job or two?**

Plan for two roles. The steps in claude.ai belong to an Owner, meaning someone with the Owner or Primary Owner role, who creates the tunnel and its tokens. The deployment belongs to an engineer, who installs the tunnel stack.

On Kubernetes, the engineer can deploy with Helm, Argo CD, `kubectl apply`, or Kustomize. On a Linux host, the engineer uses Docker Compose instead. One dependency runs from engineer to Owner: the engineer chooses who creates the certificates and tells the Owner whether a setup token is needed. Add a final ticket for after the deployment, when your organization's MCP servers are added as connectors.